**Q: What does it actually look like to teach Claude about one tricky case? I'd like wording I can adapt for my tweet sentiment prompt.**

Pair a warning with an example. State the corner case in a sentence, then demonstrate it with a sample input and the ideal answer, each wrapped in XML tags. For sarcasm in a prompt that classifies tweets as "Positive" or "Negative", add this:

```
Be especially careful with tweets that contain sarcasm.
For example:
<sample_input>
Oh yeah, I really needed a flight delay tonight! Excellent!
</sample_input>
<ideal_output>
Negative
</ideal_output>
```

The first line names what Claude should watch for. The tagged pair then supplies a tweet that sounds enthusiastic but expresses a complaint, along with the right label. Together they give Claude a clear pattern for sarcastic content that might otherwise be misclassified.